A contract-drafting product pays for all Claude API usage itself and re-invoices clients by spreadsheet. Its developer wants each client's Claude organization billed directly.

A billing connection in Claude Platform OAuth (beta) lets an app bill a customer's Claude organization for requests the customer directs it to make. The flow starts with a `POST` to the pushed authorization request (PAR) endpoint, `https://auth.claude.com/v1/oauth/par`:

```json
{
  "client_id": "YOUR_CLIENT_ID",
  "client_assertion_type": "urn:ietf:params:oauth:client-assertion-type:jwt-bearer",
  "client_assertion": "JWT_FROM_YOUR_IDENTITY_PROVIDER",
  "response_type": "code",
  "redirect_uri": "https://app.example.com/callback",
  "scope": "billing:attribution offline_access",
  "state": "RANDOM_SINGLE_USE_VALUE",
  "code_challenge": "YOUR_CODE_CHALLENGE",
  "code_challenge_method": "S256",
  "connection_type": "organization_shared",
  "connection_auth_target": "platform",
  "user_profile_id": "CUSTOMER_USER_PROFILE_ID"
}
```

The first three fields authenticate the app, using a JWT from its identity provider. For `scope`, the choices are `billing:attribution` alone or `billing:attribution offline_access`, where the second also gives the app a refresh token.